**Q: We have a lot of flags in Statsig and I don't want anything rewriting our code unseen. My understanding is that the Confidence plugin for Claude Code plans a migration first and lets me check it before it executes. Correct?**

That is correct. Each feature flag migration in the Confidence plugin follows a three-step workflow. The first step plans the flags, the second plans the code changes, and the third executes. The plugin's listing in the Claude plugin marketplace gives the reason for this order: it lets you "review every step before committing." The workflow is the same for all four platforms that the plugin migrates to Spotify Confidence, namely PostHog, Eppo, Statsig and Optimizely.